**Q: Is a "proactive" loop in Claude Code a single special command I need to learn?**

No, it is a combination of several tools. The summary of the Claude Code article "Loop engineering: Getting started with loops" describes the proactive loop as the one where you hand off the prompt itself, and recommends it when the work is both recurring and well-defined. To build one, you draw on what the other loop types use, namely custom verification skills, `/goal`, `/loop` and `/schedule`, and add dynamic workflows, which orchestrate agents. The article gives bug reports, issue triage, migrations and dependency upgrades as suitable streams of work.